**Can we move Linked billing customers to a new OAuth app later?**

*We might reorganize our products next year and register a fresh OAuth app in the Claude Console. Will customers who linked their Claude organizations carry over?*

Their connections won't work with the new app. In Linked billing (in beta on the Claude API), a customer links their Claude organization to your app so that they pay for the Claude usage in your product. The resulting connection works only with the app that the customer linked.

For that reason, keep Linked billing on one production OAuth app for as long as you offer it. A separate app for testing is fine, but its connections belong to it alone.